Marta, a backend developer at a ticketing startup, spotted a typo in her project ID in `~/.claude/settings.json`. She corrected it in another window while her Claude Code session stayed open, sent a new prompt, and began to doubt the fix when nothing seemed different.

Her setup uses Claude Models on Google Cloud (Anthropic managed), the Claude API that Anthropic runs and that she reaches through her Google Cloud project. When troubleshooting this provider, every change to an environment variable should be followed by a restart of Claude Code. That applies to `ANTHROPIC_GOOGLE_CLOUD_PROJECT`, the variable she edited, as well as to the other provider variables.

Marta exits, runs `claude` again, and enters `/status` at the prompt. The `GCP project` line should now name the corrected project. If `/status` still doesn't show the change, the next step is the troubleshooting topic "A value you set is ignored."